Exporting an Anthropic key, token, or base URL does nothing for a program built on the SDK client for Claude Models on Google Cloud (Anthropic managed). That client disregards all three variables: `ANTHROPIC_API_KEY`, `ANTHROPIC_AUTH_TOKEN`, and `ANTHROPIC_BASE_URL`. A deployment that wants to configure the credential through its environment has no client-specific variable to set. It uses the Application Default Credentials variable, `GOOGLE_APPLICATION_CREDENTIALS`, which holds the path to a service account key file.